The workout-design golden answer in the Claude Cookbook recipe "Building evals" (March 3, 2024) is a set of instructions for a human grader, covering three categories. Required content is 50 or more reps of pulling leg exercises, 50 or more reps of pulling arm exercises and ten minutes of core. Stretching or a dynamic warmup is optional. Any other meaningful exercises are forbidden. Examples mark the boundaries: deadlifts count and squats do not, while rows count and presses do not, since squats and presses are pushing exercises.